Say a customer of your Claude-based product is an individual with country `"ES"`, reference `"user-4821"`, an active account and a pro plan. When you create that customer's user profile (the record that attributes their Claude API requests) with `POST /v1/user_profiles`, the plan can go in a top-level `metadata` object. The entity type, country, reference, onboarding time, account status and an `email_hash` if you send one belong in `external_user_details`. All of these fields are optional.

```json
{
  "metadata": { "plan": "pro" },
  "external_user_details": {
    "entity_type": "individual",
    "country": "ES",
    "reference_id": "user-4821",
    "onboarded_at": "2026-03-15T10:00:00Z",
    "account_status": "active"
  }
}
```